The example text for Section 6.5.1 Rescue Medicine, in the NIH/FDA protocol template of Anthropic's clinical-trial-protocol skill, is a fill-in passage with placeholders in angle brackets. The author chooses whether the study site <will/will not> supply rescue medication, whether it is <provided by the sponsor/obtained locally>, and names the permitted drugs at <specify name(s)>. The passage says rescue medication use should be delayed, if possible, for at least <insert timeframe> after the study intervention is administered. It also requires recording the date and time of administration plus the rescue medication's name and dosage regimen.